An app that streams Claude's status lines still needs an indicator of its own, such as a spinner, to show from the start until the first line comes in. That line may never come, because a thinking block is allowed to have zero of them, just as it may have many. This variability is part of how thinking titles behave on the Claude Messages API, where they are in beta and set with `display: "titles"`.